The tool call test has a precondition beyond the fingerprint match when an MCP tunnel in Claude Enterprise switches to a certificate authority (CA) that setup added. After an Owner confirms that the install's CA fingerprint matches the added CA, a Helm install waits until no old pod is left. A Docker Compose install waits until each added host has the new server certificate. The test through the tunnel follows, and the old CA is revoked only if it passes.